The pre-delivery gate in the ip-legal plugin's `cease-desist` skill (Anthropic's claude-for-legal repository) is a block shown to the user before a cease-and-desist draft is presented. It states that the text is a draft for attorney review and lists three consequences of sending. The letter can trigger a declaratory judgment action in a jurisdiction of the recipient's choosing, and a well-funded recipient can use it to pick a hostile forum. Overbroad or bad-faith assertions can be used against the sender through §43(a)(1)(B) claims, Rule 11 sanctions, or attorneys' fees under the Lanham Act / Copyright Act. It also starts a dispute that may not settle cheaply.